**`data/tunnel-domain` and `data/tunnel-token` in an MCP tunnel install**

`data/tunnel-domain` and `data/tunnel-token` are files that the setup component writes during the programmatic-access Docker Compose install of an MCP tunnel on Claude Platform (research preview). The setup component is the container, run with `docker compose run --rm setup`, that provisions the tunnel through Workload Identity Federation. The first file holds the tunnel's domain and the second holds its token. Load the domain before writing the proxy config, and load the token before starting the stack:

```bash
export TUNNEL_DOMAIN=$(sudo cat data/tunnel-domain)
export TUNNEL_TOKEN=$(sudo cat data/tunnel-token)
docker compose up -d
```